**Q: I saw "Core Primitives WG" mentioned in an MCP discussion. Is that a product, a spec version, or what?**

Neither. The Core Primitives Working Group is one of the Model Context Protocol (MCP) community's working groups. Its job is to coordinate proposals that improve MCP's core primitives. The MCP roadmap names the group under the priority area called Improved Primitives, which is where its mandate comes from. At present the group concentrates on tool results, specifically their shape, their stability, and their audience. The roadmap also leaves the remainder of that priority area open, so the group can define further work there itself.